An old paragraph in a library-catalog cleanup agent's prompt tells Claude to announce each step with "Now checking:". The maintainer deletes it, expecting savings on the Claude API bill, and sees no movement.

Existing transcripts could have predicted this. The check is to count the artifacts an instruction demands, here the phrase "Now checking:", and subtract the times that marker appears in the prompt itself. A near-zero corrected count means the instruction was being ignored.

Ignored text is dead weight. It triggers no actions and is nearly free while cached, so deleting it will not cut cost. The "nearly free" part depends on caching, which a nonzero `cache_read_input_tokens` in responses helps confirm. To find real savings, the maintainer should look at instructions with high corrected counts that cause redundant actions, and test those on the agent's eval.